Seconds after asking Claude in the team channel to update several items in his own issue tracker, Kwame realizes that he named the wrong sprint. His first instinct is to open the tracker in another window and watch for edits to undo.

Claude Tag gives him a direct control. The task is running on his personal connectors, the tools he set up in his own Claude account, which Claude can use in a channel where this is available to his organization. To halt it, he finds Claude's message saying that it is going to use his connectors and selects **Stop** under that message.

Stopping matters here because Claude acts under Kwame's name in those tools, including making changes. He can then send a new request that names the right sprint.